An operations director likes the idea of stopping a rogue agent automatically but fears a false alarm could halt order processing. Anthropic's Zero Trust for AI agents guide describes both the mechanism and its limits. When behavior baselines (records of normal agent activity) and anomaly detection are combined with automated response, an agent that deviates from its established patterns can trigger automatic privilege reduction or a full shutdown before it causes damage. The guide sets three conditions on that response: the organization defines it, it is appropriate for the risk, and it is designed for minimal operational impact. The director's company therefore chooses which deviations warrant reduced privileges and which warrant shutdown.